"Your own CA" is the certificate option that adds a minimum remaining lifetime to the certificate authority (CA) certificate of a Claude Enterprise MCP tunnel. Under it, more than 90 days of validity must remain. The basic rule covers every CA certificate that you bring, whichever option you choose: the certificate must be within its validity period. The 90-day condition applies only to "Your own CA".